Last in line, after caching, prompt, model and effort work is done, comes the question of whether several models should share a Claude app's task to save money. The answer is usually no. A team is considered only after a preflight on the task's shape, and it must outperform what adjusting effort already delivers for free, as mapped by the model×effort frontier from Step 2. This final stage is Step 6 of the eval-driven cost-reduction search order.